**Q: Finance is asking whether merging Chat and Cowork changes how we're charged, and how we cap it. What do I tell them?**

Pricing for the unified Claude experience on Claude Enterprise stays usage-based, and the spend controls you have today continue to apply. What may change is consumption: depending on the task, agentic work such as running code or creating files can use more tokens than a quick chat. To manage that, admins can set spend limits at three levels: the organization, a group, and an individual member. Pooled group budgets are another option. A pooled budget gives a group one shared monthly amount that its members draw from.